**Reading live crypto market data with Claude**

A finance student named Tobias is writing a seminar paper on how crypto markets move within a day. He would like to discuss current prices and trading activity with Claude instead of working only from old examples.

The Revolut X plugin, listed in the Claude marketplace on claude.com, lets Claude read live market data. Its listing names five kinds: the market catalog, tickers, candles, order-book depth and public trades. With the plugin added, Tobias can ask Claude to read the tickers, pull up the candles, check how deep the order book is, or go through public trades.

This market data sits alongside the plugin's account features, which look up the signed-in user's balances and orders. The market side is for reading only: the Revolut X plugin does not place, replace or cancel orders.